Priyanka does firmware work on a remote build server and lets Claude work through long tasks there from her laptop. She used to leave the laptop open, because idle sessions were stopped, and with the app closed or the lid shut each reply was followed by a long stall.

Claude Desktop v2.110.0 (2026-09-15) changed both behaviors for Code sessions that run over SSH or in WSL (Windows Subsystem for Linux). Those sessions were changed to keep running when left idle in the background instead of being stopped. The same release fixed them stalling for up to 10 minutes after each reply while the desktop app was closed or the computer was asleep. If Priyanka is on an earlier version, updating Claude Desktop brings in both the change and the fix for her SSH sessions.